**Claude Managed Agents: agent has `inference_geo` pinned. Session overrides `model`. Does the pin survive?**

Only if you restate it. In the Managed Agents beta, `inference_geo` is an optional field of the agent's `model` object. A session can replace `model` by passing `agent` as `{type: "agent_with_overrides", id, version?, ...}`, and two outcomes follow.

When the `model` override includes `inference_geo`, that value is applied to the session. When the override omits it, the agent's pin is cleared for that session, so leaving the field out doesn't mean "inherit from the agent".

To keep the pin while changing the model, write the override's `model` as an object and include the same `inference_geo` value that the agent uses. The clearing is local to that session.